**I'm new to the Anthropic Terraform provider. Is there any way to see when my storage bucket was last checked, and what format is the time in?**

There is. The `anthropic_beta_external_storage` resource, which represents a bucket in your organization's own cloud account, exposes a read-only string called `last_checked_at`. It gives the time at which the bucket's latest recorded check ran, formatted in RFC 3339.

You'll find it in three of the nested blocks of the `status` attribute: `status.active`, `status.available` and `status.draining`. Each of those blocks also has `healthy`, a boolean for whether the bucket passed that same check. Keep in mind that `healthy` can stay `true` after the bucket stops working and shouldn't be used for monitoring.